Anthropic's mcp-tunnels plugin builds a small container stack on the user's host to connect Claude with an MCP server in a private network. Two containers are the core: mcp-proxy, which is Anthropic's proxy, and cloudflared, the tunnel agent. A third, hello-mcp, is optional. It is a FastMCP sample server, used only when the user has no MCP server to expose yet.